Right after changing keys, a developer at a grocery delivery company saw a short burst of signature mismatches on the service that screens staff prompts to Claude. He had deployed the new key promptly, and the mismatches soon stopped on their own.

His service is the AI security server for Inference hooks, a Claude Enterprise feature that sends signed requests and waits for an allow or deny verdict. Clicking **Rotate secret** under **Request signing** cuts over to the new signing secret immediately, and no request carries signatures from both secrets. Even so, requests signed with the previous secret can still arrive briefly after rotation.

That explains the burst: those late requests don't match the new secret. The server's signature verification has to handle this switchover, and the plan should account for the fact that the old secret can't be retrieved after rotating.